**List Bundle Credentials and Get Bundle Credential (Claude Tag)**

List Bundle Credentials and Get Bundle Credential are the two read endpoints for the credentials held by a Claude Tag Bundle in Anthropic's beta Organization API.

```
GET /v1/organizations/claude_tag/bundles/{bundle_id}/credentials
GET /v1/organizations/claude_tag/bundles/{bundle_id}/credentials/{credential_id}
```

The first lists the Bundle's credentials with the newest first, ordered by `created_at`. The second returns one credential, selected by `credential_id`. Neither response contains a secret.